# How to take an MCP extension from Experimental to Beta

These steps follow SEP-3392 (Extension Lifecycle, created 2026-09-25), which defines maturity stages for Model Context Protocol (MCP) extensions.

1. **Submit an Extensions Track SEP.** An Extension Maintainer (someone listed in the repository's `MAINTAINERS.md`) or the Working Group submits it under SEP-2133 and the SEP guidelines. Review works as for a Standards Track SEP. The SEP has to identify the Working Group and the Extension Maintainers and have a reference implementation in an official SDK.
2. **State the intended destination.** The SEP SHOULD say whether the extension aims for Stable or for promotion to Core, the core specification. This signals intent without committing anyone. Extension Maintainers MAY change the destination during Beta and SHOULD announce that like a breaking change. The SEP that ends Beta makes the decision.
3. **Settle the repository.** An extension in an `experimental-ext-<name>` repository has to move into an `ext-<area>` repository. That is either an existing one for the area or a new one from the Core Maintainers, who MAY rename the experimental repository as they did for `ext-tasks` and `ext-skills`.
4. **Move the specification once the SEP is accepted.** An Extension Maintainer opens a pull request that places it at `specification/beta/<name>` and links the SEP. A Core Maintainer approves it. Stage changes are the only repository changes that need Core Maintainer approval.
5. **Fix links.** GitHub does not redirect moved paths, so the Extension Maintainers update whatever the move breaks.
6. **Check the listing.** The MCP website's extensions page MUST show the current stage and, for Beta, the intended destination.

Throughout, the extension MUST remain associated with a Working Group or Interest Group, and SEP-2133's licensing, contributor license grant, trademark and antitrust terms continue to apply.